**Two jobs in Python resource reading, and the imports behind them**

Reading a resource from a Model Context Protocol (MCP) server in Python involves wrapping the URI string before the request and parsing JSON content after the response. Both appear in a client's `read_resource` function:

```python
result = await self.session().read_resource(AnyUrl(uri))
```

```python
return json.loads(resource.text)
```

The wrapper in the first line is available after `from pydantic import AnyUrl`. The parser in the second line requires `import json`. These imports are added first, before the function is written.